`AudioType` is an enum in the Zoom Windows SDK, defined in `meeting_audio_interface.h`. Another SDK header, `meeting_participants_ctrl_interface.h`, uses it at line 139 but doesn't include the file that defines it. The Windows build-errors guide in the Zoom plugin for Claude names this as the root cause of errors that appear when a project has this line:

```cpp
#include <meeting_service_components/meeting_participants_ctrl_interface.h>
```

The compiler then reports:

```
Error C3646: 'GetAudioJoinType': unknown override specifier
Error C2059: syntax error: ')'
```